**Q: For "Add certificate" on my Claude MCP tunnel, I'm planning to upload `tls.crt`, since that's what the proxy serves. Correct?**

No, upload the CA certificate. In the quickstart for MCP tunnels (research preview on Claude Platform), that file is `data/ca.crt`. The server certificate `data/tls.crt` is signed by that CA and is what the proxy reads from its mounted `data` directory.

In the Claude Console, go to the tunnel detail page, click **Add certificate**, and either upload `data/ca.crt` or paste its contents. You can confirm the result at a glance, because the **Needs certificate** badge beside the tunnel's name disappears once the certificate is added.